Which model calls did a Claude Code session make, how many tokens did it use, how much latency did it show, and how did the agent's execution flow? Those four areas are the ones a Claude marketplace listing says its plugin makes visible: model calls, token usage, latency and agent execution flow. The plugin making that claim sends trace data to Langfuse and is called Langfuse Observability.